To compare the models on the market, a couple of people on Cursor's early team ran offline evaluations, tried the models in their own internal use (dogfooding) and set up A/B tests. Cursor, an AI coding platform, was running on other models by default at that point. According to co-founder Michael Truell, the evaluators were surprised to find one model a big jump, and the company acted quickly on it. That model was Claude Sonnet 3.5, and Truell dates a multi-year run of improvements, one with each later model, from it.